**Q: Once the guided first run of computer-use-best-practices is done, what comes next?**

The `first-run` skill for that demo, in Anthropic's claude-quickstarts repository, closes by having Claude offer two follow-ups and let the user choose. One is trying the desktop tool, which requires the Screen Recording and Accessibility permissions and moves the user's real mouse and keyboard. The other is exploring the dev UIs, where the tool panel lets the user call each tool by hand without the model in the loop. Claude then ends by pointing to two parts of `README.md` for deeper material: "Configuration" and "Effective caching and context pruning".